EFS access, one requirement for setting up the beta Enterprise Frontier Safeguards on Claude Models on Google Cloud (Anthropic managed), is granted to your organization, and obtaining it can alter settings you can't change back. You also need `roles/claude.admin` on the Google Cloud project whose organization will use EFS. If you plan to use your own encryption key, customer-managed keys must be turned on for the organization too.